**`expires_at` and the real container lifetime**

`expires_at`, returned in the `container` field of Claude API responses, is a rolling timestamp that is shorter than a container's full lifetime and doesn't report it. The code execution containers used by programmatic tool calling expire 30 days after creation. A container that has been inactive for about 5 minutes is checkpointed, and a request that sends its ID inside the 30-day window restores it. The 30 days count from when the container was created, so a client tracking that limit cannot read it from `expires_at`.